# Worked example: updating a wrapper tool for Claude Code 2.1.359

A developer maintains a tool that drives Claude Code on Linux through Amazon Bedrock. It parses streamed events, reads the terminal footer and answers permission prompts. She checks each part against version 2.1.359, released January 5, 2027.

**Stream parser.** The tool passes `--include-partial-messages`. On Bedrock the release added `ping` keep-alive events to that output. They are safe to ignore, so she makes the parser drop them.

**Timeout.** Her setup had `CLAUDE_STREAM_IDLE_TIMEOUT_MS=300000`. After the change on Bedrock, cutting a reply at 5 minutes while pings were still arriving required a second variable, so she sets both:

```bash
export CLAUDE_STREAM_IDLE_TIMEOUT_MS=300000
export CLAUDE_ENABLE_BYTE_WATCHDOG=0
```

**Footer matcher.** The code looked for ⏵⏵. On Windows and Linux the release redrew the mode arrows as ►►, and tools that read the screen should accept both. She matches either string.

**Permission handler.** Her `--permission-prompt-tool` returns `updatedPermissions`. Claude Code was changed to skip allow rules in that value when they lack `ruleContent` and carry unrecognized fields, and the same applied to hooks and SDK hosts. She finds one such rule and corrects it.

**Dead code.** A branch handled `doc_*` tools from the retired Documents plugin. Support ended in this release and Claude Code stopped running those tools, so she deletes the branch and uninstalls the plugin.